**Skipping the re-clone when a marketplace remote can't be reached**

By default, a background auto-update check that can't reach or authenticate to a plugin marketplace's remote makes Claude Code try a fresh clone of the marketplace. A user of a private marketplace may prefer that Claude Code leave the local checkout alone in that case, with no re-clone attempt and with plugins continuing to run from their last synced state. The way to get this behavior is to set `CLAUDE_CODE_PLUGIN_KEEP_MARKETPLACE_ON_FAILURE=1`.